`inferenceGatewayAutoModeServerChecks` is a boolean key among the gateway settings of Claude Desktop on 3P, labeled "Server-side Auto mode checks" in the app and available since version 4.16336.0. Turning it on sends session details so that the inference provider checks risky actions. For Auto mode the key is deprecated in favor of the **Allow Auto mode** setting. An administrator who wants to keep session details from the provider in Code turns Allow Auto mode off.